**Q: Why does the litigation-legal plugin care whether I'm plaintiff or defense?**

The side you represent changes how much of the work is framed. Right after the role question, the `/cold-start-interview` skill in anthropics/claude-for-legal asks "Which side do you mostly represent?" The choices are plaintiff/claimant, defense/respondent, both, or varies by matter.

The skill calls the answer load-bearing for risk-calibration framing, demand-letter posture, discovery stance and the way chronologies are built. It feeds `/demand-draft`, `/demand-received`, `/subpoena-triage`, `/chronology` and `/claim-chart`. Under plaintiff framing, for instance, demand letters are assertions and discovery is offensive, while defense framing treats them as received and responsive.